**Earlier messages in a Claude resume request**

A resume request is the new Messages API request that an app sends to continue an interrupted streamed reply. In the simplest case its `messages` list has two user messages: the original question, then the saved text with a request to continue. In a longer chat that pair is not enough, and the earlier messages of the conversation have to be included as well. This form of resuming is for text only and needs Claude 4.6 or a later model.